**Runner stopped after Claude Code self-hosted guided setup**

*Q: Finished the setup wizard, everything looked great, and now my runner isn't running anymore. Did I break something?*

Probably not. The last step of `claude self-hosted-runner setup`, the guided setup for a Claude Code self-hosted environment (public beta, Team and Enterprise plans), can stop the runner it started. Leaving the setup before that step keeps the runner running.

How you restart it depends on your version. On Claude Code v2.1.341 or later, the setup offers to start the runner again if it has stopped when setup ends, so accept that offer. On earlier versions, follow `./runner-setup/CHEAT-SHEET.md`, the cheat sheet the setup wrote. Once the runner is running, route a session to the environment.